**My MCP server's tools never change. Why all the notification plumbing?**

*It's a tiny server with a fixed tool list. Building notification support for it feels like overkill.*

SEP-2549, a Model Context Protocol (MCP) proposal created 2026-04-09, names this exact burden as something it aims to reduce. Without a TTL (a time-to-live hint saying how long a result stays fresh), both sides, client and server, have to implement infrastructure for subscribing to and delivering notifications. The proposal observes that many simple servers have feature lists that change infrequently or never, and yet they still need that machinery if they want clients to stay current. Adding a TTL to list responses is its answer. For what is required today, consult the current MCP specification.